**Someone described task budgets to me as a hard kill switch on tokens. Accurate?**

No, the budget is advisory. A task budget, a beta feature of the Claude API enabled with the `task-budgets-2026-03-13` header, tells Claude how many tokens it has for a full agentic loop, meaning all the work it does in response to one user message without tool results. A supported model such as `claude-opus-5-6` uses that number to regulate itself on long agentic tasks, prioritizing work and finishing gracefully as the allowance is consumed. Four kinds of tokens count against it: thinking, tool calls, tool results and output. Tool results are easy to forget, so include the size of what your tools return when you choose a figure.